**When starting over costs the user nothing**

If nobody's experience suffers from running a generation again, a failed or incomplete Claude response does not have to be stitched back together. Error-handling code that used to resend the partial text as a prefill, meaning a partial assistant message for Claude to continue, can simply retry the request. This advice holds only when there is no UX penalty. The old method is closed on Claude 4.6 and later models and Claude Mythos Preview, where a prefilled last assistant turn produces a 400 error.